**Which setting takes a workspace off Enterprise Frontier Safeguards?**

A workspace leaves Enterprise Frontier Safeguards (EFS, a beta feature) when its Sealed Safety Data setting stops naming the organization's own Amazon S3 bucket. Unless the workspace goes back to Legacy Zero Data Retention (ZDR), Anthropic-managed storage becomes the destination for new Sealed Safety Data. Don't expect this at the moment the request returns, since neither a detach nor an attach takes effect right away. In the Admin API, the change is made by giving `inference_data_privacy.safeguards_storage` the type `internal`.